Before a lab meeting, a pharmacologist named Idris needs solid evidence of how others have used AI at work. His web searches keep returning blog posts and vendor pitches.

The Claude Academy course AI Fluency for Scientists (beta) supplies a literature-review prompt template to send to Claude at claude.ai:

```
I'm a [your role] and my work focuses on [your research area]. Search for credible sources that show how people have used AI to transform how they work. I want peer-reviewed studies and reports from serious institutions, not blog posts or marketing.

Give me a table: what they did, what evidence there is that it worked, and a link.
```

Idris fills in the two blanks, ideally covering his question, model system and method without piling on detail. The template states which sources he accepts and requests a table with the evidence and a link.